Every model that a data engineer tries fails the same three tasks in her pipeline-repair test set, from the cheapest to the strongest, and she wonders whether those tasks are simply very hard.

The audit checklist in the eval-audit-and-sweep skill, part of Anthropic's "Picking the Right Model" workshop materials, points her to the environment first. It says to check that the place where the agent works actually has what the task requires: dependencies installed, documentation present, services reachable and fixtures (prepared test data) populated. A task that fails for every model because a package is missing, or because a fixture file was never committed, is measuring the environment and not the model.

One distinction matters when she inspects those three tasks. The checklist says such gaps should be told apart from deliberate obstacles that are part of the task.